**Q: We're moving our Claude Code settings into the Enterprise Admin Console next week. What should my rollout email to developers cover?**

Each developer's message needs these six items:

- The name of the organization to select in the browser
- How to get credentials for your provider, or how to sign in to your gateway, Amazon Bedrock proxy, Google Cloud, or Microsoft Foundry
- How to set a proxy or a certificate, if your managed settings used to set one
- What your OpenTelemetry collector receives from their sessions, if you set a collector
- What administrators can see when Claude Code downloads your settings, if usage analytics is on
- The sign-in steps, and what signing in changes

Send it straight after removing the old managed settings. Until a developer signs in, neither the old file nor the console settings apply on that computer.